"Token has been revoked" is the text of Zoom OAuth error 4741. The token lifecycle guide in the partner-built Zoom plugin's OAuth skill explains it as a token that was explicitly revoked, and the action it prescribes is for the user to re-authorize. The same guide describes explicit revocation as an app calling the `https://zoom.us/oauth/revoke` endpoint, after which the tokens become invalid immediately.